To get citations that point at a specific passage instead of a long stretch of text, divide the retrieved material before sending it to the Claude API. Citations of developer-supplied search results begin and end at text block edges, so short blocks that each cover one topic produce tighter boundaries. In practice this means placing several small `{"type": "text", "text": "..."}` entries in the `content` array of each `search_result` block, with `citations.enabled` set to `true`.